**Code review: a deny rule and a PreToolUse hook for Claude Code**

The change under review adds a permission rule and a command `PreToolUse` hook, which runs ahead of a tool call and checks file paths. The comments draw on Claude Code 2.1.359 (January 5, 2027).

The proposed deny rule:

```
WebSearch(release notes)
```

**Comment 1.** Permission checks don't match a `WebSearch` rule that has words in the parentheses, whether it is a deny rule or an ask rule. Version 2.1.359 added a startup warning for this form. To cover every search, write the bare name:

```
WebSearch
```

The hook script picks its base folder with this line:

```bash
root=$(pwd)
```

**Comment 2.** Take the folder from the hook input instead. The release added `session_root_dir` there: the folder the session works from, such as its worktree. A shell `cd` does not move it.

**Comment 3.** The files being checked may be reached through symbolic links. Consider the `bindResolvedPaths` option, which 2.1.359 added for command and HTTP `PreToolUse` hooks. With it, the hook is given `resolved_paths`, the paths that symbolic links lead through, and the file tool call opens those paths and no others.

**Comment 4.** A `PreToolUse` hook can end with an error and so fail to block the tool call. The release added a warning for that case in Claude Desktop and VS Code, so watch for it while testing there.

**Comment 5.** To see how long this hook takes, read `hook_durations` on the `hook_execution_complete` OpenTelemetry event, another 2.1.359 addition.